`async_tools` is the session-creation setting that enables async tools in Claude Managed Agents (beta). With async tools, the agent keeps working and can answer messages while slow tool calls are still running. The setting is supplied at session create. On the client side, the application watches the events that the session streams back and answers each tool call as that call's event arrives.